CSS selectors for forty pet-supply shops live in one developer's spreadsheet, and a few break every week. All her reorder bot really needs is to say which control it wants.

With the browser use tool on the Claude API (`browser_toolset_20260801`), Claude describes the element in words through the `find` member tool. Its `query` input is natural language, for example `"search field"`, or:

```json
{ "query": "add to cart button" }
```

Her application runs the call in its own browser and returns up to 20 matches. Each match carries a reference tag such as `[ref_2]`, the same format in which `read_page` labels elements of the accessibility tree. One tagging routine can therefore serve both members. The API states the 20-match limit to Claude without enforcing it, so her code has to trim the list itself.